**The outbound proxy drops a header**

After the network team at a regional newspaper tightens its proxy's header allowlist, Arjun's integration shows a new 400 `invalid_request_error` on its Security posture call:

```text
anthropic-version: header is required
```

The proxy is stripping `anthropic-version`, which every Claude Compliance API request should carry, set to an available API version. Only some endpoints, such as the Security posture endpoint, answer an omitted header with this message, so its absence elsewhere does not show that the header arrived.

A colleague proposes having the proxy inject a date of its own choosing. An empty or unavailable value is refused by every endpoint, with a message that repeats what was sent:

```text
anthropic-version: "2026-10" is not a valid version
```

Arjun gets `anthropic-version` added to the allowlist and sets it once in his shared HTTP client to a version from the published list of API versions.